**`--approve-harness` stays out of unattended rounds**

`--approve-harness` is the flag that records the hash checked by the eval scaffold's harness-integrity gate, which detects changes to harness files. It belongs to the user, and an unattended round of `/claude-api hillclimb` must never pass it. When a round on a Claude-powered app alters a listed harness file, whether through a slip or a proposal from the analyzer subagent, the following run is blocked until the user has looked at the diff and agreed to it.